Collective memory for a group of collaborating AI agents can take the form of one central knowledge repository. Every agent has both read and write access to it, which is how the agents share context with one another. The name for this design in Anthropic's "Building Effective AI Agents" guide is the blackboard architecture, a way of implementing collaborative multi-agent systems in which agents work as peers toward collective goals.